# What happens when an MCP server rejects a tool call

A call that an MCP (Model Context Protocol) server refuses is treated as the model's mistake to correct, not as a reason to abort. In the Rust version of the "Build an MCP client" tutorial (2026-07-28 docs version), the `Err` branch of `session.call_tool` notes the failure, reports it to Claude and moves on to the next tool:

```rust
Err(error) => {
    final_text.push(format!("[{name} failed: {error}]"));
    tool_results.push(json!({
        "type": "tool_result",
        "tool_use_id": id,
        "content": format!("Tool call {name} failed: {error}"),
        "is_error": true,
    }));
    continue;
}
```

Claude receives the message and gets another chance. The field that flags the block as a failure is `is_error`.